Offering several approaches to the same problem would fragment the Model Context Protocol (MCP) ecosystem. MCP instead settles on one well-designed path, even though that means making harder decisions early, with a more cohesive protocol as the goal. Extensions serve as the place for testing that single path, while the specification is where the commitment is made. The design principle behind this is named "convergence over choice."